# How Claude for Government reports a tenant restriction refusal

A tenant restriction limits which Claude for Government tenants can be reached from an agency's network. The agency's proxy or secure web gateway injects an `Anthropic-Allowed-Tenant-Ids` header containing an allowlist of tenant IDs, and Claude for Government refuses any request that authenticates as a tenant missing from that list. The refusal takes one of three forms, depending on where the user meets it.

**At sign-in.** Someone attempting to sign in to an unlisted tenant lands on a page titled **This account isn't permitted from this network**. The page advises them to use an authorized account or to contact their IT administrator.

**Inside the product.** A session may already be open at the moment the proxy begins adding the header, or an application may send a request in the background. In both cases the product shows this error: **Your organization restricts which accounts can be used from this network. Contact your IT administrator.**

**On a direct API call.** The response has status HTTP 403, the error code is `tenant_restriction_violation`, and the message is `Access restricted by network policy. Contact your IT administrator.`

All three forms point the user to IT, and none of them names the tenants that would have been accepted. A blocked user therefore cannot learn from the refusal which account to switch to. Administrators should store a record of the allowlist next to the proxy configuration, so that help desk staff can answer such questions without inspecting the appliance itself.